**Is there a Morning Consult plugin for Claude?**

Yes. Morning Consult is listed in the Claude Marketplace as a plugin, and its page has an "Add to Claude" link for adding it. The listing describes it in one line: "Global market intelligence: brands, economy & politics." The longer description says the plugin puts Morning Consult intelligence to work in the AI tools that teams already use. So a team that works in Claude and wants Morning Consult data there can find the plugin on claude.com, in the marketplace's plugins area, under the name Morning Consult.